**Q: A classmate told me the claude-for-legal law-student plugin predicts what will be on our final. So whatever the exam forecast lists is what the professor is going to test?**

That overstates it. The exam-forecast skill in Anthropic's law-student plugin analyzes past exams from the same professor and forecasts the upcoming one, and you run it like this:

```
/law-student:exam-forecast [class]
```

The skill uses the marker `[UNCERTAIN — framing]` to note that a forecast is a weighting for study time, not a prediction. Read the result as guidance on how to divide your study hours among topics rather than as a statement of what the exam will contain.